Finding the right connection between two entities and labeling it correctly are separate achievements, and a score that disregards predicate wording captures only the first. A link with a wrong label passes such a check as long as its endpoints are right. For this reason the relation recall figure from the claude-cookbooks knowledge graph evaluation, published by Anthropic, should be read as an upper bound.